**Q: I'm drawing up a migration plan for a dozen batch pipelines spread over different Claude models. Which ones shouldn't move to Claude Opus 5.6?**

Hold back any pipeline that needs more than 128,000 output tokens in a single turn. Extended batch output, where the `output-300k-2026-03-24` beta header lifts the batch `max_tokens` cap to 300,000, works on these models:

- Claude Opus 5.5, Opus 5, Opus 4.8, Opus 4.7 and Opus 4.6
- Claude Sonnet 5.5 and Sonnet 5

Claude Opus 5.6 doesn't offer it, and a batch request above 128,000 returns an error there even with the header. A pipeline that depends on the longer output should stay on the model it uses today. As far as this limit goes, the others can move once their `max_tokens` is 128,000 or lower.